The group of Claude API calls that fail with a key from any organization, when sent from a `limited` cloud sandbox in Claude Managed Agents (beta), includes these:

- redeeming a fallback credit (some Messages API requests)
- creating or updating agents, sessions, environments or deployments
- sending session events
- running or unpausing a deployment
- adding a file to a session
- rotating a repository's token

Each returns 400 with a key from the session's organization, and 400 or 403 with a key from another organization. The errors reach sandboxes in stages from December 14, 2026.